Anthropic's support for open-source security, as the company describes it on its cybersecurity solutions page, consists of three actions. It extends access to capable models, it funds the foundations behind critical open-source software, and it discloses vulnerabilities responsibly when Claude finds them. Anthropic explains the effort by saying that "The internet runs on critical software maintained by people with limited resources."